**Who started Ambral, and what problem were they after?**

Jack Stettner and Sam Brickman founded Ambral, an AI-powered account management startup from Y Combinator's W25 batch. Anthropic's November 2025 article on three YC startups described the problem this way: as B2B (business-to-business) companies scale, the founder-level customer intimacy that drives early growth becomes impossible to maintain, and account managers routinely juggle 50 to 100 accounts simultaneously. "You can't give an effective account management experience with 1/50th of someone's attention," Stettner said. He stated Ambral's aim as follows: "We're trying to provide the experience of every customer having a one-to-one account manager."